A geography teacher circulating during leveled group work wants to know in advance which errors each group is likely to make, what to say when she hears one, and when to gather a few students together. Rule R5 in the social studies reference of Anthropic's `k12-lesson-differentiation` skill requires per-level misconception notes in the teacher plan of every differentiated lesson. The notes have three parts: common disciplinary errors specific to each level, a teacher prompt, and a signal for pulling a small group. They are sourced from the Learning Commons Knowledge Graph when available and drafted otherwise. Since the errors are specific to each level, her plan would give notes for the Below, At and Above tiers rather than one general list.